# The Life Cycle of a Session Budget

Spending in a Claude Managed Agents session (beta `managed-agents-2026-04-01`) can be bounded by a budget, which is a hard cap counted at list prices and expressed in USD, the only supported currency. Over raw HTTP, a budget begins at creation, may be changed, and may be removed.

## Creation

The only moment to add a budget is the `POST /v1/sessions` request that creates the session. A session started without one cannot be given one afterward. The body below sets a $25.00 ceiling, since `amount` is a count of cents written as an integer string:

```json
{
  "agent": { "type": "agent", "id": "agent_abc123" },
  "environment_id": "env_abc123",
  "async_tools": { "type": "enabled" },
  "budget": {
    "type": "limit",
    "max_list_cost": { "amount": "2500", "currency": "USD" }
  }
}
```

This body refers to its agent by `type` and `id` alone. The object form of `agent` also accepts a version, as in `{"type": "agent", "id": "agent_abc123", "version": 1}`, and both shapes are valid at session creation.

## Change

An existing cap is adjusted with `POST https://api.anthropic.com/v1/sessions/$SESSION_ID`:

```json
{ "budget": { "type": "limit", "max_list_cost": { "amount": "4000", "currency": "USD" } } }
```

Raising and lowering are both permitted. The floor for any new value is the list cost already consumed, which the cap has to exceed. If a session capped at $25.00 has consumed $12.00, a cut to `"1500"` meets the rule and a cut to `"1000"` does not.

## Removal

Posting `{ "budget": null }` to the same session URL takes the cap away entirely. This transition runs in one direction: a session whose budget was removed can never have one added back.